A wedding photographer's portal has a "get my original back" button on the roadmap, meant to fetch pictures that clients sent to the album-layout agent. That button can't be built on the Files API of self-hosted Claude Managed Agents, which is in preview. For uploads, clients can upload files, list them, read their metadata and delete them, but downloading an upload isn't supported. The portal has to keep its own copy of the originals.

The finished album is a different case. Clients can download whatever the agent writes under `/mnt/session/outputs` in its sandbox, and the server tells the agent about that directory. This depends on sandbox file copying, which begins with the Files API on Docker Compose and must be turned on separately on Kubernetes.